**I thought the whole point of eval-driven tuning was to measure everything empirically. Why would I start with a calculator?**

Because arithmetic with the rate card, the price list for the models you are considering, can exclude whole configurations with zero eval runs. In a Claude cost-reduction search, do that paper calculation before spending anything. If the prices alone show that a configuration cannot come out cheaper by the margin you registered, there is no reason to pay for runs of it.

Use the same pricing basis that you locked for the search: the price sheet, cache-adjusted or not, promo or standard. The configurations that survive the arithmetic still go through the eval, where their quality and real cost are measured.